At a fintech company, the developer-experience lead has configured a company plugin marketplace in Claude Desktop, with some plugins installed automatically and some required. Colleagues working in Cowork have them, but developers on older builds say their Code sessions do not, so she has been sending around manual setup notes.

Updating the app closes the gap. For third-party (3P) deployments, Claude Desktop v1.32352.0 (2026-08-17) changed admin-configured plugin marketplaces, set through `allowedPluginMarketplaces` (beta), to apply to Code sessions as well as Cowork. The change covered automatically installed plugins and required plugins too.

She moves the developers to 1.32352.0 or later and keeps her existing `allowedPluginMarketplaces` entries. It is worth reviewing that list before the rollout, because plugins that she picked with Cowork users in mind will also apply to Code sessions.